## `downloadDir` in `BetaNodeFilePolicy`

`downloadDir` is an option of `BetaNodeFilePolicy` in the Anthropic TypeScript SDK's beta browser toolset (`browser_toolset_20260801`). It does not move downloads. It bounds the paths the model may see, and only with `exposeDownloadPaths: true`. The driver itself must be pointed at one dedicated download directory, outside every upload root and out of reach of the model's other tools. `BetaNodeFilePolicy` compares `downloadDir` with the upload roots as written, ignoring letter case, so pass real paths and not symlinks.

```ts
new BetaNodeFilePolicy({
  uploadRoots: ['/task/uploads'],
  downloadDir: '/task/downloads',
});
```